Halfway through a month-end close, an accountant tells the bookkeeping agent that it also needs the payroll system. The agent runs on Claude Managed Agents, and its session already holds hours of reconciliation work. The developer's workaround has been to end the session, start another with the extra connection, and paste in a summary of progress.

That restart can be avoided. On May 19, 2026, Claude Managed Agents gained the ability to update the agent's MCP server and tool configurations associated with an active session. An MCP server is a service that supplies tools to the agent, and here the payroll system is exposed through one. The developer updates the MCP server configuration for the running session to include payroll. Tool configurations could be updated for an active session as well.